The same block of setup appears in six places in a genealogy site's backend: which model to call, the instructions about citing parish records, and the list of tools. When one copy gets edited, the other five drift out of date.

Claude Managed Agents (beta) keeps that setup in a single reusable definition called an agent. An agent holds five things: the model, the system prompt, tools, MCP servers and skills. The developer creates it once and from then on references it by ID across sessions, where a session is a running instance of the agent that performs a specific task.

For the genealogy site, the record-research setup becomes one agent. Each family-tree request starts a session that points to that agent's ID and to an environment, the configuration for where sessions run.